**Where the complete content of a previewed event comes from**

On a Managed Agents thread stream in the Claude API (beta), the full content of an event is carried by the final event, once it is produced. The earlier previews come with only a best-effort promise, so a client takes the complete content from the final event and not from the fragments. On Stream Session Thread Events (`GET /v1/sessions/{session_id}/threads/{thread_id}/stream`), those previews are enabled with `event_deltas[]` and are named `event_start` and `event_delta`.